API key expiration reached the Claude Console on July 8, 2026, for both API keys and Admin API keys. The person creating a key chose its expiration at that moment from three kinds of option: a preset, a custom duration, or **Never**. API keys are created on the Console's API keys page (platform.claude.com/settings/keys), and Admin API keys on the Admin keys page (platform.claude.com/settings/admin-keys). Keys that already existed were unaffected by the change.